**I see `cache_control` sometimes beside `model` and sometimes inside a content block. What's the difference, and when would I want the second one?**

Those are the two modes of Claude API prompt caching. At the top level of the request, `cache_control` turns on automatic caching, the recommended mode, which caches the last cacheable block. Placed on a specific content block, it is manual cache control: you choose which block gets the marker.

Pick manual control when you need fine-grained say over what is cached. In the TypeScript SDK, a manually marked block looks like this:

```typescript
{
  type: "text",
  text: "You are an expert on this large document...",
  cache_control: { type: "ephemeral" },
}
```

Without that need, the single top-level parameter is the simpler choice.